**Before and after: upgrading Claude Code from 2.1.223 to 2.1.228**

Someone moving from Claude Code 2.1.223 (August 6, 2026) to 2.1.228 (August 11, 2026) picked up the changes below, among others.

| Area | Before | After | Version |
|---|---|---|---|
| Bedrock cross-region inference profile | Derived from `AWS_REGION` | `ANTHROPIC_BEDROCK_REGION_PREFIX` could prefer a specific profile | 2.1.224 |
| Fullscreen scrollback after repeated compactions | Most recent interval only | Full pre-compaction history | 2.1.224 |
| Expired or missing Google Cloud credentials on Vertex AI | Retried for minutes | Failed within seconds | 2.1.228 |
| Cross-session message display | Collapsed line | Sender and body inline | 2.1.228 |

The two cloud-provider rows affected different people. Bedrock users received a new environment variable on August 7, 2026, to set when they wanted a profile other than the region-derived one. Vertex AI users learned about a credential problem much sooner after the August 11, 2026 release.

The fullscreen change mattered in long sessions that compacted more than once, because earlier stretches of the conversation stayed reachable by scrolling.

Cross-session messages are messages that one Claude Code session sends to another. They did not exist in 2.1.223, so the "before" entry in that row describes the versions between the feature's arrival in 2.1.224 and the display change. Version 2.1.228 made one further adjustment: when you messaged a Remote Control session on another machine, your Remote Control session name appeared as the sender.